**Q: I'm about to publish a Claude Code plugin whose MCP server needs an API token. What's the right way to handle the token so I don't leak it?**

The mcp-integration skill in Anthropic's plugin-dev plugin gives three things to do and three to avoid. Use environment variables for tokens, as in `"Authorization": "Bearer ${API_TOKEN}"`. Document the required variables in the plugin's README so users know what to set. And let the OAuth flow handle authentication. On the other side, never hardcode tokens in the MCP (Model Context Protocol) configuration, never commit them to git, and never share them in documentation. The README should name the variable, not contain the token itself.